**Q: Our services are spread over AWS, Google Cloud and a bit of Azure. Will Claude Code cloud sessions be able to reach those providers' domains, or do I need to allow each one?**

Many are already allowed when the cloud environment uses **Limited** network access with **Allow package managers** checked, as a new one does. The default allowlist has `*.amazonaws.com` and `*.api.aws` for AWS, and includes cloud.google.com and `*.googleapis.com` for Google Cloud. Microsoft and Azure entries include azure.com, dev.azure.com, `*.microsoftonline.com` and packages.microsoft.com. Oracle and Java are represented by hosts such as oracle.com and java.com, and `*.r2.cloudflarestorage.com` is listed too. Organizations with the unified HIPAA configuration applied should check that configuration's network access rules for their reachable domains.